The agent battle at Code w/ Claude 2026 Tokyo was described on its session page as a head-to-head agent build-off on a shared game harness. Under that description, each participant would build an agent and submit runs, while scores and a live game feed streamed to a leaderboard on the big screen. The session page closed its description with a challenge to attendees: "Can you build the top-performing agent in the room?"